# Decision guide: which Claude Code version does your agent view setup need?

Agent view, started with `claude agents`, dispatches and monitors background sessions, which are Claude Code conversations that run without an attached terminal. It is in research preview. Some fixes matter only on a certain platform, installation method or configuration.

| Your setup | Release with the fix |
| --- | --- |
| npm installation | v2.1.246 |
| Linux or WSL | v2.1.247 |
| Windows | v2.1.248 |
| Plugin marketplace shared by several sessions | v2.1.251 |

**If you install with npm,** v2.1.246 covered the period when `npm install -g @anthropic-ai/claude-code` is replacing the binary. When the background service that sessions rely on failed to start then, Claude Code allowed the install up to ten seconds and retried before reporting `EACCES: permission denied`.

**If you run Linux or WSL,** v2.1.247 ended the hang that followed the death of a session's terminal host process. The session failed within seconds with a reason, a silent open stopped after about ten seconds and offered a restart, and `Enter` on the row restarted the session with its conversation. The command `claude attach <id>` reported the cause and exited. Before that release it waited without an error, and agent view stayed on `opening… · esc to cancel`.

**If you use Windows,** v2.1.248 taught Claude Code to decode the key records from a terminal tab left in win32-input-mode by an earlier program. Until then, `claude agents` launched in such a tab did not respond to keys.

**If your sessions load marketplace plugins,** v2.1.251 kept them available when a session starts while another Claude Code process refreshes that marketplace, as a sibling session's marketplace auto-update does. Previously the session could spend its whole run without that marketplace's skills, agents, hooks and MCP servers.